The 409 returned by `POST /v1/agents/{id}` in Claude Managed Agents depends on the supplied `version`, not on whether the other fields would change anything. `version` is the optional optimistic-concurrency check on an agent update, and it has to equal the agent's current version. An update carrying any other number is rejected even when every field it sends already equals the stored value. The remedy is the usual one: read the agent again, take its current version, and retry.